**To be safe across platforms, can I send every MCP header and let the API take whichever one it supports?**

Don't do that. Headers starting with `mcp-client` aren't fallbacks for one another: each switches on a different version of the MCP connector, the beta feature that connects Claude's Messages API to remote MCP servers. A request should carry exactly one, and it's up to you to choose one that the platform serving the request accepts.

Combining them can break the call outright. When `mcp-client-2026-11-21` appears alongside any other `mcp-client` header, such as `mcp-client-2026-09-15` or `mcp-client-2025-11-20`, the API returns a 400 error. The one-header rule covers only the MCP family, so betas for unrelated features can still travel in the same request.